**Viewing and updating organization API keys from TypeScript (beta)**

An organization's API keys are listed at GET /v1/organizations/api_keys, which yields a `BetaAPIKeysPage`. One key is addressed at /v1/organizations/api_keys/{api_key_id}, where GET reads it and POST changes it, in each case yielding a `BetaAPIKey`. The Anthropic TypeScript SDK exposes these beta operations as `list`, `retrieve` and `update` on `client.beta.organization.apiKeys`; of the three, `retrieve` alone has no parameters object in its signature.

```ts
client.beta.organization.apiKeys.list({ ...params })             // GET, collection
client.beta.organization.apiKeys.retrieve(apiKeyID)              // GET, one key
client.beta.organization.apiKeys.update(apiKeyID, { ...params }) // POST, one key
```